**Design note: how long Claude code execution data lasts**

An application that uses the Claude code execution tool deals with two storage locations, and each has its own lifetime.

The first location is the container, the server-side sandbox in which Claude's commands run. Everything processed inside it falls under one rule: retention for up to 30 days. That includes execution artifacts, the files you uploaded and the outputs produced.

The second location is the Files API, which is used to upload files for analysis and to download files that code execution creates. Files that code execution creates there persist until you delete them. The container's 30-day limit does not clear them.

For a reporting feature in which Claude generates charts, this suggests two design choices. A chart needed months later should be read from the Files API, since the container is not long-term storage. Cleanup of those files is the application's job, so the design should include a deletion step for charts that are no longer wanted.

Retrieval uses this endpoint:

```text
GET /v1/files/{file_id}/content
```

The Python, TypeScript and Ruby SDKs expose it as `client.files.download()`, and the CLI offers `ant files download`. C# and Go use `client.Files.Download()`, Java and Rust use `client.files().download()`, and PHP uses `$client->files->download()`.

The design record should also state the feature's data handling status. Requests to `/v1/messages` that include the `code_execution` tool are not eligible for zero data retention (ZDR), and the tool is not HIPAA eligible either.